**Can I shut my laptop down and keep using Remote Control from my phone?**

No. Remote Control connects the Claude mobile app to a Claude Code session on your own machine, so that machine has to be on, with either Claude Code or the Desktop app running. If you know the computer will be off, choose one of the cloud options in the Claude app. A cloud session runs on cloud infrastructure and fits a task in a GitHub repository. A project is a conversation where Claude coordinates parallel threads of related work and reports back. Neither of those needs your laptop.